**Q: Exact `if` condition for "this item was refused" in Claude Message Batch results? Python.**

Test two things on each entry's `result`: the type is `"succeeded"`, and the message's stop reason is `"refusal"`.

```python
client = anthropic.Anthropic()
batch_id = os.environ["MESSAGE_BATCH_ID"]

refused_ids = []
for entry in client.messages.batches.results(batch_id):
    result = entry.result
    if result.type == "succeeded" and result.message.stop_reason == "refusal":
        refused_ids.append(entry.custom_id)
```

The first check is needed because a request declined by a safety classifier is reported as `succeeded`. The second is what separates it from the other succeeded results. `batch_id` has to be the ID of a batch that has ended. After the loop, `refused_ids` holds the `custom_id` of every refused request, ready for looking up the original prompts in your own data.